Output tokens are a latency lever in Claude apps as well as a cost lever. Streamed tokens are latency that the user perceives directly, so the amount of generated text affects the wait as well as the bill. In latency-bound products, where response time is the binding constraint, output-token prompting (prompting aimed at reducing output tokens) rises in priority among the available optimizations.